**I'm new to administering Claude Desktop. We want people to use Claude through Google Cloud and sign in with Google. Is that possible, and how?**

It is. For third-party (3P) deployments, Claude Desktop v19.28495.1 (2026-12-15) added two inference providers to the Admin Console: Claude Platform on AWS, and Claude Models on Google Cloud (Anthropic managed). The same release added Google sign-in for the Google Cloud one.

Wait until all computers have this version, then:

1. Set `inferenceCredentialKind` to `interactive`.
2. Enter a desktop-app OAuth client in `inferenceVertexOAuthClientId` and `inferenceVertexOAuthClientSecret`.
3. List the models in `inferenceModels`.